**`BetaComplianceReviewVerdictParam`**

`BetaComplianceReviewVerdictParam` is an object in the Claude platform's beta Compliance API that holds the caller's conclusion on one message of a review case. Its `determination` field is `"violation"` or `"no_violation"`. Its `item_id` field is a string, the `item_id` of one of the case's `transcripts`. A transcript, of type `BetaComplianceReviewTranscript`, is one flagged message of a review case. In this example the `item_id` value is a placeholder:

```json
{"determination": "no_violation", "item_id": "<item_id of a transcript>"}
```